**Pairing session transcript: connecting risk detection email to a relay**

Two engineers are setting up the `mail` settings of a self-hosted Claude Managed Agents server so that risk detection, which reviews agent sessions, can email about new high-risk ones.

**Noor:** Our other tools use port `465`, so I put that in `mail.port`.

**Felix:** What does `check-mail` print?

**Noor:** `mail.port: 465 is a port for TLS from the first byte`.

**Felix:** Change it to `587`. If you later see `the server does not offer the upgrade`, STARTTLS is missing, and we'd need a mail server or port that offers it.

**Noor:** Changed and restarted. Now there's `i/o timeout`.

**Felix:** That one shares a fix with `connection refused` and `lookup`. Check `mail.host` and `mail.port`, then check that our server can reach them directly.

**Noor:** Both values are right, but the network team only opened `465` toward the relay.

**Felix:** Then ask them for direct access on `587`.

*Later that day.*

**Noor:** The connection works, and the message is `the server offers no sign-in form this sender can use`. Should I reset the password?

**Felix:** No. That message asks for a change on the mail server: its owner turns on `PLAIN` or `LOGIN` sign-in.

**Noor:** They turned on `LOGIN`. Now it says `the server answered 535`.

**Felix:** That's the message where we fix `mail.username` or the password.

**Noor:** The username has a typo. I'll correct it and restart the server.